**Claude could just be told to be careful. What do I actually gain by having an Agent Skill produce a plan and check it with a script before executing?**

That approach is called plan-validate-execute, and it gives you four things. First, timing: validation finds problems before any change is applied. Second, objectivity: a script provides machine verification of the plan. Third, reversible planning: Claude can revise the plan repeatedly while the original files stay untouched. Fourth, clear debugging: the script's error messages point at specific problems. In a PDF form-filling Skill, for example, Claude can keep reworking a `changes.json` plan file against the validator while the PDF itself remains as it was.